**Q: No downtime records for the day. Does `daily-production-report` just leave that part blank?**

It must not. Under the downtime record contract of the claude-for-manufacturing plugin, in Anthropic's claude-plugins-official repository, having no downtime records at all makes the `daily-production-report` skill degrade, and it says that downtime data was not available. The contract's rule is "Never render an empty section". Its reason is that a blank downtime area reads as no downtime, so a reader would conclude the machines never stopped, when the report simply had no records to show. An explicit statement that the data was unavailable keeps those two situations apart.